A change to a single setting in a Claude Enterprise organization may not stay contained, since it can ripple into other parts of the configuration. The reason is that the rollout decisions on Structure & Identity, Access, Governance, Spend, and Visibility are connected through dependencies. Learning them in dependency order is the approach taken by "Deploying Claude Enterprise with Confidence," the Claude Academy course that walks through all five.